**Host-side tool handlers in the MongoDB fraud review agent (Claude Managed Agents)**

Host-side handlers are the Python functions that do the database work for each custom tool in the Claude Cookbook's fraud review agent, which pairs MongoDB Atlas with Claude Managed Agents. They use `pymongo` and execute inside the host application's own process (the notebook, in the cookbook), never inside the agent's sandbox. When the agent calls a custom tool, the session pauses, the host runs the matching handler, and the JSON result goes back. The agent receives results only. It has no direct access to the database or to the connection string.